**Q: Will Anthropic give us any tooling of its own for younger users, or is it all on us?**

Anthropic may make technical measures available that tailor product experiences for certain end users, including minors. The example it gives is a child-safety system prompt, which it may provide to organizations whose products incorporate its API(s) and serve minors. Anthropic also warns that such measures, while helpful, are not infallible. They should be used in conjunction with your organization's own safety features, such as age verification or content filtering, so that the overall approach to child safety is robust.